Work that Claude delegates to a subagent in Claude Code, such as research or a test run, can end up on Opus simply because you moved the session to Opus with `/model` beforehand. This happens with subagents that inherit the main conversation's model, which is read from the session at the moment Claude starts them. If a custom subagent should stay on a smaller model through such switches, give its definition a `model` value.